`client.skills.create()` in the Claude Python SDK creates a custom Agent Skill, a bundle with a `SKILL.md` file and any supporting scripts or resources. Passing `files=files_from_dir(...)` uploads a directory. The returned object has an `id`, and that value serves as the custom Skill's `skill_id` in Messages requests. This example creates a DCF analysis Skill:

```python
from anthropic.lib import files_from_dir

client = anthropic.Anthropic()

dcf_skill = client.skills.create(
    files=files_from_dir("/path/to/dcf_skill"),
)
print(dcf_skill.id)
```